**Skills included in DataRobot Agent Skills**

The DataRobot Agent Skills plugin in the Claude marketplace shows these skills under "What's included":

- `datarobot-agent-assist`
- `datarobot-agent-assist-build`
- `datarobot-agent-assist-simulate`
- `datarobot-agent-llm-selection`
- `datarobot-app-framework-cicd`
- `datarobot-data-preparation`

Four of these names begin with `datarobot-agent-` and concern AI agents or agent applications. The remaining two deal with CI/CD pipelines for DataRobot application templates and with getting data ready for DataRobot projects.